**Q: Doesn't compacting a Claude conversation flatten everything into one summary, recent turns and thinking included?**

It doesn't have to. On-demand compaction in the Messages API replaces earlier messages with a summary Claude writes at your application's request, and its keep-tail form summarizes only the older turns. The last few turns stay word for word, placed after the summary.

Thinking can survive too, within limits. On models with preserved thinking, the feature that governs when Claude uses thinking blocks from earlier turns, the thinking blocks in turns you keep after on-demand compaction can stay valid. That holds under stated conditions and is not a blanket guarantee, so check those conditions before relying on it.